**My understanding was that the Claude apps gateway cuts off any model request after two minutes. Yet long responses finish fine, and a Bedrock request hung far longer. Why?**

The two-minute figure is `timeouts.upstream_ttfb_ms`, default 120000, and it isn't a total request timeout. It limits time to first byte, meaning the wait for the upstream's response headers. After the headers arrive, the body streams with no wall-clock cap, which is why long responses complete.

The Bedrock behavior comes from how the default is scoped. With the key unset in `gateway.yaml`, the 120000 default covers only `provider: anthropic` upstreams. For every other provider, Amazon Bedrock included, the gateway waits as long as one hour for the response to start.